**Q: I keep hearing there's a Claude plugin for Zoom developers. What is it for, and where do I find it?**

The Zoom plugin is a Claude plugin for planning, building and debugging Zoom integrations. It lives in the `partner-built/zoom-plugin` directory of Anthropic's GitHub repository `anthropics/knowledge-work-plugins`.

Its README describes four jobs. The plugin helps choose the right Zoom surface, meaning the part of Zoom's platform an app is built on. It also helps shape the implementation, debug failures, and route into the right Zoom references. The stated aim is to do this "without making the user read the whole doc tree first," so a developer can begin from an app idea or a bug report instead of reading through all of Zoom's documentation.